Safety evaluations of Claude Mythos 5, Anthropic's verification-required model for cybersecurity and biology research, are published together with those of Claude Fable 5. The deployment decisions for the two models appear in the same place. A developer who wants that information about either one should look for the joint document, the system card for Claude Fable 5 and Claude Mythos 5.